**Code review: a shell setup for reading flagged messages on Claude Platform**

The job under review calls the Safety Cases API on Claude Platform to read flagged messages. Its setup step:

```bash
export ANTHROPIC_API_KEY="$DEVELOPER_KEY"
# ANTHROPIC_AUTH_TOKEN is inherited from the CI environment
```

**Comment 1: wrong credential type.** `DEVELOPER_KEY` is a Developer API key. On Claude Platform, a message read made with that kind of key returns 404, so the failure looks like missing data although the credential is at fault. The job has to send an access token for flagged messages.

**Comment 2: leftover variables.** Both variables can hold credentials that don't belong to this job. Unset them when they do:

```bash
unset ANTHROPIC_API_KEY
unset ANTHROPIC_AUTH_TOKEN
```

**Comment 3: token requirements.** Switching to a token isn't sufficient alone. The token needs the `flagged_messages:read` scope, and the user or service account behind it needs the admin role. Those are the items to verify when a read returns 403.

**Comment 4: network origin.** This organization has an IP allowlist. Confirm that the CI runner's address is on it, because the request has to come from an allowed address. This check also belongs on the 403 checklist.

**Comment 5: handling 401.** The job currently treats 401 as a reason to try the same token again. On a message read, 401 means that the credential is invalid, expired, or revoked, and the remedy is a new access token for flagged messages. After getting one, unset `ANTHROPIC_AUTH_TOKEN` if the old token is still stored there.

Changes requested on all five points.